An accounting export at a software agency sums Claude cost per project, and the sum falls short of the overall figure.

In the Usage and Cost Analytics API's reports by project or project tag (beta, header `analytics-usage-cost-2026-08-24`), the total comes from the same request with its group-by values left out. A difference in the last few decimal places is rounding. For a larger gap, the developer checks these in order:

1. Confirm that rows with no project or no tag value were added.
2. Compare `data_refreshed_at` in the report and in the total. If the timestamps differ, the data was refreshed between the requests, so send both again.
3. If they match, confirm that every page was read.
4. If every page was read, send both requests again, because results can change between pages.